A freelance developer named Tomás copied a colleague's server code for connecting Claude to outside tools. It runs, but he cannot explain how the client side works, and he wants lessons that cover both halves.

The Model Context Protocol (MCP) module of "Claude with Amazon Bedrock", a course on Claude Academy, covers both. It opens with Introducing MCP, MCP clients and Project setup. Tomás then reaches Defining tools with MCP, The server inspector and Implementing a client, the lesson closest to his gap. Two lessons treat resources (Defining resources and Accessing resources), and two treat prompts (Defining prompts and Prompts in the client).

The module closes with a lesson called MCP review, followed by the Quiz on Model Context Protocol, where he can check what he retained.